**`ToolRunner` and `RunUntilDoneAsync` in the Anthropic C# SDK**

`client.Beta.Messages.ToolRunner(...)` builds the beta tool runner, which automates Claude's tool-use loop. Its first argument is a `MessageCreateParams`, and the tools come separately as the second argument. Awaiting `runner.RunUntilDoneAsync()` returns the final message. The two tool variables here are assumed to be defined earlier.

```csharp
var client = new AnthropicClient();
var runner = client.Beta.Messages.ToolRunner(
    new MessageCreateParams
    {
        Model = Model.ClaudeOpus5_6,
        MaxTokens = 1024,
        Messages = [new BetaUserMessageParam { Content = "What's 15 + 27?" }],
    },
    [getWeatherTool, calculateSumTool]
);

var finalMessage = await runner.RunUntilDoneAsync();
```